To verify webhook notifications, a Zoom General App uses a Secret Token. For the webhooks themselves there is Event Subscription, and for real-time event connections there is WebSockets. A developer looking for any of these finds them in one place, the app's Access tab, according to the App Types reference that ships with the Zoom plugin for Claude in Anthropic's knowledge-work-plugins repository.